**Do eligibility list URLs need a user profile ID?**

*They're nested under `user_profiles()` in the Anthropic Rust SDK, so I assumed the paths were per profile.*

The nesting is misleading on that point: none of the eligibility list paths contains a `user_profile_id`. The beta client `client.beta().user_profiles().eligibility_lists()` has three methods, all `GET` requests:

| Method | Path | Awaited type |
| --- | --- | --- |
| `list(EligibilityListListParams)` | `/v1/user_profiles/eligibility_lists` | `Page<BetaEligibilityList>` |
| `retrieve(EligibilityListRetrieveParams)` | `/v1/user_profiles/eligibility_lists/{eligibility_list_id}` | `BetaEligibilityList` |
| `download(EligibilityListDownloadParams)` | `/v1/user_profiles/eligibility_lists/{eligibility_list_id}/content` | `ByteStream` |

The only ID in these paths is `eligibility_list_id`, used by `retrieve` and `download`. The doubled word in `EligibilityListListParams` is the correct type name.